Putting a name and email address beside each limit in a Claude Enterprise admin report needs no separate lookup. The Spend Limits API call `GET /v1/organizations/spend_limits/effective` returns a `data` array with a row per current member, plus a `next_page` cursor. A row's `scope` gives the user ID, as in `{ "type": "user", "user_id": "user_01AbCdEfGh" }`. The human-readable details, `name` and `email_address`, sit with `user_id`, `deleted` and `type: "user_actor"` in the row's `actor` object.